**Covering for several offices from one login**

An agency's central IT administrator, Tomás, gets requests from the legal office in the morning and the grants office in the afternoon. He had started asking each office's owner to share a screen so that he could talk them through changes.

As a tenant administrator in Claude for Government, he can make those changes himself. The tenant is the agency-level deployment that organizations belong to, and a tenant administrator can open the organization admin portal for any organization in it.

When the tenant has more than one organization, an organization switcher appears at the top of the admin view. Tomás picks the legal organization there, does the work, and then selects the grants organization. The switcher's appearance depends on there being more than one organization in the tenant.